A game studio's tools programmer wants Claude Code to grind through a large refactor overnight. Nobody will be at the keyboard to answer prompts, so he plans to use either `--dangerously-skip-permissions`, which lets Claude act without asking first, or auto mode, where a classifier reviews actions in place of a prompt.

For unattended work in either mode, the starting points are the preconfigured dev container, any container or virtual machine, or the sandbox runtime (a beta research preview that needs no Docker). Each places the whole Claude Code process inside the boundary, so file tools, MCP servers, and hooks are restricted too. The built-in sandboxed Bash tool alone covers only shell commands and is not sufficient here. With `--dangerously-skip-permissions` the boundary is always needed; with auto mode it adds defense in depth but is not required in the same way.